**Q: I've always left EBITDA out of bank comps. Does Anthropic's comps-analysis skill agree? And what does it want for retailers?**

It agrees. For Financial Services comps, the skill (market-researcher plugin, financial-services repository) skips Gross Margin and EBITDA because they are not meaningful for banks. Its must-have metrics there are ROE (return on equity), ROA (return on assets), Efficiency Ratio and P/E, with Net Interest Margin and Loan Loss Reserves as optional additions. Retail/E-commerce comps get a different list. Revenue Growth, Gross Margin and Inventory Turnover are must-haves, Same-Store Sales and Customer Acquisition Cost are optional, and heavy R&D or CapEx metrics are skipped.